# Worked example: refreshing the Public Company answers

Consider a lawyer who has already set up the corporate-legal plugin from Anthropic's claude-for-legal repository and wants to update only the public company details. The plugin stores setup answers in a practice profile, a plain text file at `~/.claude/plugins/config/claude-for-legal/corporate-legal/CLAUDE.md`.

**Choosing a route.** A quick change can be typed straight into that file. The `--redo` option of `/corporate-legal:cold-start-interview` would run a full re-interview, and `--check-integrations` would only re-check what is connected. The `--module` option, which accepts `m&a`, `board`, `public` or `entities`, adds or refreshes one module, so the lawyer runs:

```
/corporate-legal:cold-start-interview --module public
```

**Answering on §16 reporting.** The module asks who tracks §16 filer transactions, offering the lawyer, outside counsel, IR or a combination. The next question is the internal target for filing Form 4, where the skill remarks: "SEC requires 2 business days; internal targets are often tighter." The lawyer then says whether the insider trading policy requires pre-clearance and who gives approval.

**Answering on the insider trading policy.** Here the lawyer states when trading windows are open relative to earnings. A second answer defines who must pre-clear, either all officers and directors or a broader list. A third describes how a blackout exception is handled if one is ever needed.

**What happens with the answers.** They are written to `## Public Company` in the profile. The lawyer should not expect a matching command yet, since the cold-start-interview skill describes Public Company skills as coming in a future release, with the profile's Public Company section ready to populate when they ship.